The Claude Code ROI guide is the file `claude_code_roi_full.md`, written by Kashyap Coimbatore Murali and kept in the GitHub repository anthropics/claude-code-monitoring-guide. Under the heading "Brownie Points: Automated Reporting", it describes handing report writing to Claude itself. Claude is asked to generate reports that bring together two kinds of data: telemetry collected from Claude Code and project management metrics from Linear. ROI in the guide's title stands for return on investment.